Changing only the model ID can break working Messages API code. A request that turns off thinking on Claude Sonnet 5.5 with `"between_tools"` fails on Claude Sonnet 5.6, because Claude Sonnet 5.6 always thinks. Any code that sets `thinking.type` to an off value has this portability problem on always-thinking models. The setting that runs on both kinds of model is low effort, and `low` is also the recommended starting level when moving to Claude Sonnet 5.6 from thinking off.